**When a paused compaction yields no summary**

A Claude API request using threshold compaction (beta header `compact-2026-01-12`) with `pause_after_compaction` can return a `compaction` block that contains no summary. In that case the application leaves its message list intact and sends the follow-up request with the complete history. Discarding older messages is appropriate only when a summary exists to stand in for them. Two conditions establish this in Python, where `compaction_block` is the block found in `response.content`, or `None`:

```python
has_summary = compaction_block is not None and compaction_block.content is not None
```